Occasionally a recipe-scaling assistant hangs. Its code keeps sending Claude API requests until it sees `"end_turn"`, and some conversations never produce that value.

The condition is the wrong way round. The client tool loop, in which the application runs tools for Claude, should continue only while `stop_reason == "tool_use"`. It exits on any other stop reason, such as `"end_turn"`, `"max_tokens"`, `"stop_sequence"` or `"refusal"`.

Leaving the loop can mean two different things. Claude has either produced a final answer or stopped for another reason that the application should handle. The developer changes the loop test to check for `"tool_use"`, then adds a branch after the loop that inspects the actual `stop_reason` value before deciding what the cook sees.